**Checking vendor keys in the road trip planner setup walkthrough**

The setup walkthrough for Anthropic's road trip planner quickstart has you test both vendor keys with curl on your own machine before the agent's sandbox is involved. The National Park Service call is a GET with the key in an `X-Api-Key` header; the Windy call is a POST with the key in the JSON body's `key` field. Each should return JSON. A 403 here points to the key, not the quickstart.

```bash
set -a; . ./.env; set +a
curl -sS "https://developer.nps.gov/api/v1/alerts?parkCode=acad&limit=1" -H "X-Api-Key: $NATIONAL_PARK_SERVICE_API_KEY" | head -c 300
curl -sS -X POST "https://api.windy.com/api/point-forecast/v2" \
  -H "Content-Type: application/json" \
  -d '{"lat":44.35,"lon":-68.21,"model":"gfs","parameters":["temp"],"levels":["surface"],"key":"'"$WINDY_API_KEY"'"}' | head -c 300
```